**Q: I'm new to Zoom Contact Center and keep finding different SDKs. How do I tell which one my project should use?**

Start from where your code will run. The Contact Center runbook in the partner-built Zoom plugin (part of Anthropic's knowledge-work-plugins repository) names three integration paths:

- **A Contact Center app inside the Zoom client** uses Zoom Apps SDK APIs and events, such as `getEngagementContext` and `onEngagementStatusChange`.
- **A website embed** uses the Contact Center web SDK/campaign script path.
- **A native mobile app** uses the Android/iOS Contact Center SDK binaries and their service lifecycle.

Confirming the path is the runbook's first check, and it says that picking the wrong one is the top source of confusion.